A help desk technician receives three screenshots from developers whose Zoom sign-ins failed. They show the numbers 4709, 4704 and 4733, and she needs to tell each person what to fix.

The OAuth 5-Minute Preflight Runbook in the partner-built Zoom plugin for Claude has a fast decision tree for Zoom OAuth errors:

- 4709 is a redirect mismatch, and the fix is the exact redirect URI.
- 4702 and 4704 mean invalid client, caused by wrong client credentials or the wrong app.
- 4733 and 4734 are code errors: the auth code is expired or invalid, so the consent flow must be restarted.
- Missing scopes are fixed by adding the scopes and re-authorizing.

She tells the first developer to correct the redirect URI, the second to check the credentials and the app they belong to, and the third to restart consent.